The `component-patterns.md` reference in the plugin-dev plugin's plugin-structure skill (anthropics/claude-plugins-official) gives three performance recommendations for Claude Code plugins. Deep directory nesting should be avoided because it impacts discovery time, the startup phase when Claude Code looks for components. Custom paths should be minimized, with defaults used when possible; a custom path is a location listed in the manifest, as here:

```json
{
  "commands": [
    "./commands/ci",
    "./commands/deployment",
    "./commands/management"
  ]
}
```

Configurations should also stay small, since large configs slow loading.